Step 2, **Check your access**, confirms that an organization has Enterprise Frontier Safeguards (EFS) before a platform continues its setup. In the Claude Console, the admin selects the organization that carries customers' traffic and opens platform.claude.com/settings/programs. A **Configure** button on **Enterprise Frontier Safeguards** means access is in place. If there's no button, the admin reloads the page after a few minutes. Continued absence means checking the cases that need another step.